**Q: I've illustrated professionally for years and I understand the describe-and-revise cycle with AI tools. Where does the 4D Framework put the bigger questions, like which parts of a piece I keep for myself?**

Those belong to the outer loop. Anthropic's 4D Framework for AI Fluency arranges its four competencies into Two Nested Loops, and the outer one consists of Delegation and Diligence. It covers two kinds of matter: the decisions about what gets handed over and what stays yours, and the responsibilities you carry when the work goes into the world. The cycle you already know, describing what you want, evaluating the result and refining, is the inner loop of Description and Discernment. That loop runs inside the work, while the outer loop runs around it.